In async tools for the Claude Messages API, ``unexpected `tool_use_id` found in `tool_result` blocks`` means two things are true at once: the result isn't the first one for a call, and `messages` hold no async call with its `tool_use_id`. Search `messages` for a `tool_use` block with that `id`. When none turns up because the ID is wrong, correct the ID. When none turns up because a message thread contains the call, move the late result ahead of any text in the first message of the continue request. The error is a 400.